**Handover note: taking over a hill-climb whose grader may have drifted**

Hi Daniela,

You are inheriting our `/claude-api hillclimb` run, the loop where we change the Claude-powered support app, rerun a fixed eval and keep what helps. One failure bucket (a group of failing cases with a shared root cause) needs your attention first: the cases about changing a shipping address.

We have added address-change content in three rounds now. Each addition reads as correct to me, and the bucket has not moved. Three resisted rounds is the point at which the rubric for that bucket gets re-read, so please do that before drafting a fourth round.

You may remember that we verified the eval was trustworthy before the loop began. That check proved it for the start of the run only. A grading problem confined to one feature can still come to light much later.

I also went looking for a suspicious spike in the score history and found none, which clears nothing. Mid-run grader drift does not appear as an implausible jump. Its symptom is a feature that refuses to improve regardless of the content we give it. The two causes to look for are a rubric that is slightly wrong for this one feature and a canonical answer that has gone out of date.

Should you end up editing the rubric:

1. Re-grade everything, meaning every variant from its stored outputs, and not only the address cases.
2. Quantify the shift by comparing old and new grades before overwriting them: how many cases moved, and whether the variant ranking changed.
3. Take those numbers to Omar, who owns the app, and decide with him whether our existing rounds still stand. They do not carry over by default.

Thanks,
Jun